Setting `scope` on a `wag` credential asks for OAuth scopes without guaranteeing them. The value is a space-separated list, with entries such as `tickets:read`, and the MCP server's authorization server determines which ones to grant. The field can be removed when no scopes are needed. In that case the authorization server applies its default scope or refuses the request. This credential type serves workload authorization grants in Claude Managed Agents, a Claude API beta available by request.